**`CLAUDE_CODE_PROJECT_DIR_NAME`**

`CLAUDE_CODE_PROJECT_DIR_NAME` is a Claude Code environment variable that lets you pick the name of the `<project>` directory, the folder under `projects/` where a session's transcripts and auto memory are stored. Without it, Claude Code derives that name from the whole working directory path. Set it alongside `CLAUDE_CONFIG_DIR`, the variable that relocates Claude Code's storage. It requires Claude Code v2.1.234 or later and fits a host that embeds Claude Code with a separate config directory per session.